**Two ways a Claude Code plugin manifest can fail**

After fetching a plugin, Claude Code reads its manifest at `.claude-plugin/plugin.json`, and the read can fail in two ways. The file may not be valid JSON at all. It may also be well-formed JSON that breaks the schema, as when a required field is absent and validation prints `name: Invalid input`. The first case is reported as `Plugin <name> has a corrupt manifest file` followed by `JSON parse error:`. The second appears as `has an invalid manifest file` followed by `Validation errors:`.